`webinar:read:livestream` and `webinar:update:livestream` are the Zoom granular OAuth scopes for "Get live stream details" and "Update a live stream", as listed in the Zoom plugin's scopes reference in Anthropic's knowledge-work-plugins repository. Each of them has `:admin` and `:master` variants. A third endpoint, "Get a webinar's join token for live streaming", takes `webinar:read:live_streaming_token` or `webinar:read:live_streaming_token:admin`, and the reference shows no `:master` variant for that token scope.